**Q: I have a personal Claude account and my agency just gave me a Claude for Government one. It's all Claude, so can't I use either login in either place?**

The accounts are not interchangeable. Personal Claude accounts use `claude.ai`, which is a separate host from the Claude for Government service. Your personal account cannot sign in to Claude for Government, and your Claude for Government account cannot sign in to `claude.ai`. Use the personal login at `claude.ai` and the agency login on the Claude for Government service. For administrators, the separation also means that a tenant restriction, the network allowlist of Claude for Government tenants, does not govern access to `claude.ai`.